**Will my Claude API key work against our own Managed Agents server?**

*We have a service that calls Anthropic's hosted Managed Agents today. Ops just stood up a self-hosted server. I figured I'd change the URL and leave our Claude API key in place.*

The URL is one of two changes. A self-hosted Claude Managed Agents server authenticates with a server API key, which takes the place of the Claude API key that you use with the hosted service. So set the base URL to your server's address and replace the key as well.

The API itself is the same one that Anthropic's hosted Managed Agents service exposes, which is why code written for the hosted service can target your server. Be aware that some features need a server setting first, and some agent fields depend on your inference provider.